**Q: New to this. Am I right that the portfolio review in Claude for Financial Advisors won't tell me whether a client's portfolio is suitable?**

Yes, you have it right. The portfolio-rebalance-review skill in Anthropic's Claude for Financial Advisors plugin makes no suitability or legal determination, and it tells Claude never to state that a portfolio is or isn't suitable. What it surfaces for you to weigh is the drift (how far the allocation has moved from its targets), the tax impact, and what each proposed change addresses. This limit also shapes the wording of the review. Because suitability is not Claude's call, every risk and drift figure is written as within or outside a reference rather than as good or bad.